`high` effort combined with image tools is the setup that read charts better than a tool-free `max` setup when Claude Sonnet 5.5 was tested. Effort controls how much the model thinks, and image tools let it crop, zoom, or run code on the picture. The `high` configuration was the more accurate of the two and cost a fraction as much. For charts, then, adding tools does more for Claude Sonnet 5.5 than turning effort up.